An inline visual in a Claude chat differs from a full artifact. It is a diagram, chart or interactive view that streams in at the spot where the answer's text would otherwise have appeared. The conversation carries on afterward, so the user can keep asking questions and Claude can build further visuals in response.